Freelance translator Kenji has built up many Claude projects, one per client. He opens two of them daily and has to hunt for them each time. One has a misleading name, and several belong to contracts that ended long ago. A colleague told him to "star" his favorites, but he can't find a star anywhere.

The current action is pinning. A Claude project can be pinned for quicker access; an earlier version of the project page called this starring, which explains his colleague's advice. Kenji pins the two projects he uses every day. For the rest of the tidying, Claude lets him edit a project's details, so he can fix the one that is poorly labelled. Projects he has finished with can be archived or deleted, which gives him two options for the old client work.